A part the plant has never made anything like still needs hours, but a confident figure built on nothing is ruled out. The lack of a comparable is stated plainly first. Hours then come from rung 3, the confirmed geometry estimate, if there is one, and otherwise from rung 4, first principles. Every operation shows which rung it used and what would firm it up, with the split between setup and run preserved. These rungs belong to the hours ladder used by the quote-build skill in Claude for Manufacturing.